`workflow_run.phase_started` tells a Claude Managed Agents (beta) client that a workflow, the program an agent wrote to run many agents, has entered a phase. The event identifies its run with `workflow_run_id` and its phase with `workflow_run_phase_id`:

```json
{
  "type": "workflow_run.phase_started",
  "id": "sevt_01def...",
  "workflow_run_id": "wrun_01J8XkN5uT3vHpLqRfWdY2",
  "workflow_run_phase_id": "wrph_01Kd3a1f3",
  "processed_at": "2026-10-09T14:01:46Z"
}
```

The phase value matches an `id` in the `phases` list that `workflow_run.created` delivered. The API doesn't guarantee that match, so handle a phase that isn't in the list.